**A pull request that merged too early**

A pull request can be merged as soon as reviewers approve it, while review comments are still open, when Claude was told in Slack only to "Babysit this PR until it merges". That wording mentions the merge and none of the other requirements. Someone who also wanted the comments resolved and their own final go-ahead, on top of the approvals, needs to write each of the three down. The Claude Tag habit that covers this is stating the full end condition, with every part of what done means.